Two fields, `id` and `email`, make up the sample object for a user who has been removed from a Zoom account:

```json
"object": {
  "id": "user789",
  "email": "jane.smith@example.com"
}
```

Six fields appear for a newly added user: those same two plus `first_name`, `last_name`, `type` and `created_at`. In the WebSockets event reference of the Zoom plugin for Claude, the short example belongs to `user.deleted` and the longer one to `user.created`.